**Are there any ready-made patterns I can follow when designing a skill, say for a long procedure or a strict output layout?**

The skill-creator skill in Anthropic's financial-services repository points to two guides, chosen by what your skill needs. For multi-step processes, it refers to `references/workflows.md`, which covers sequential workflows and conditional logic. For specific output formats or quality standards, it refers to `references/output-patterns.md`, which covers template and example patterns. Skill-creator describes both files as containing established best practices for effective skill design, and it lists them under Step 4 of its process, the stage where a new or existing skill is edited.